**Briefing: Who Fixes What in Agent Battle**

Agent Battle is the Minecraft workshop on Claude Managed Agents in anthropics/cwc-workshops. Its troubleshooting command, `/cwc-fix`, separates problems that go to the facilitator from problems solved on the participant's machine.

**For the facilitator.** An event server that cannot be reached, shown by a failing `$EVENT_URL/api/config`, is restarted by the facilitator from their hosting dashboard. The participant only needs to flag it, and their bot reconnects by itself when the server returns. Bugs in workshop code take a similar route. Workshop rules bar Claude from editing `bot/`, `harness/`, `event/`, `setup.sh` or `host.sh`, so an actual bug there is described and left for the facilitator to fix upstream.

**For the participant's machine.** In SOLO mode, a tunnel that has become unreachable is re-minted locally:

```bash
rm -f /tmp/cf-tunnel-8888.log && ./setup.sh
rm -f .agent_cache.json
```

The second line is needed because the public hostname changes, which moves the agent's MCP URL.

The last resort is also local. When `./setup.sh --restart` does not repair the stack, the command's "nuclear option" stops it with `./setup.sh --stop` and clones https://github.com/anthropics/cwc-workshops into a new directory named `cwc-fresh`. Inside `cwc-fresh/agent-battle`, the participant's three environment variables are exported again and `./setup.sh` is run. The command reports that this has cleared at least one otherwise undiagnosable relay-registration failure, in which the socket opened cleanly, an instant 1006 followed, and the server never saw the message.